**The competitor `stage` field in asset-comps enumeration**

`stage`, in each competitor entry of the asset-comps skill's `enumeration.json` (Anthropic's anthropics/life-sciences repository), gives the drug's development status in the indication of the subject asset, meaning the drug being analyzed. It takes one of eight values: Preclinical, Phase I, Phase II, Phase III, Under review, Marketed, Withdrawn or Discontinued. Two companion fields go with it. `stage_region` says where that stage holds, such as US, EU, China, Japan or global, and `stage_source_url` gives the supporting link. Any higher stage reached in another indication or region is recorded separately in `other_stages`.